After deploying a profile that controls the desktop app, Elena, a hospital endpoint administrator, notices that some Cowork behavior traces back to settings her colleague wrote for the developers' terminals. She had assumed her profile was the only thing governing Cowork.

Two separate sets of settings are involved. The Claude Desktop policy, installed on macOS or Windows by a device management tool, holds keys such as `isDesktopExtensionEnabled` and `otlpContentCapture`. Claude Code's managed settings are a different mechanism, and they also apply to Cowork (local mode), because Cowork runs Claude Code on the member's computer. When preparing for the HIPAA configuration on Claude Enterprise, Elena reviews both. For example, `cleanupPeriodDays`, which controls how long a computer keeps Cowork tasks, is a Claude Code managed setting and not a Claude Desktop policy key.